The `STATES.md` checklist in the fraud-detection skill of `anthropics/healthcare` identifies several states whose Medicaid provider policy takes the form of administrative rules. Oregon has no provider manual; its policy is the set of OAR Chapter 410 divisions, published as HTML. Oklahoma's policy is OAC 317 Chapter 30, split into about 85 per-specialty HTML Parts and accompanied by a Provider Billing Manual PDF. Kentucky combines Provider Type Summary PDFs with 907 KAR regulations, the latter in HTML.